Skipped rows and repeated rows would both distort a Claude Code cost report built from many pages of results. The Claude Code Analytics API guards against each: a pagination session keeps one consistent data boundary, so fresh usage data showing up midway does not cause records to be missed or duplicated. The mechanism is cursor-based pagination, in which the opaque `next_page` token, passed back as `page`, encodes where the last record was positioned.